**Looking up one MCP tunnel by its ID**

A developer who holds the ID of an MCP tunnel and wants that tunnel's record from the Claude API sends a GET request to `/v1/tunnels/{tunnel_id}`, substituting the ID into the path. The request has to include `anthropic-beta: mcp-tunnels-2026-06-22`, since it goes to the Tunnels API, a research preview that can change with no deprecation period. This single-tunnel lookup is called Get Tunnel.

```
GET /v1/tunnels/{tunnel_id}
anthropic-beta: mcp-tunnels-2026-06-22
```